**When a bucket ARN names an External Storage**

Take the partition of the region where a bucket lives, add the bucket's name, and assemble them as follows:

```
arn:<partition>:s3:::<bucket_name>
```

That ARN acts as an identifier under two conditions together: the request goes through Claude Platform on AWS, and the storage has `aws` as its `provider_config.type`. In that case the ARN is the External Storage ID, the value passed as `external_storage_id` to the beta Get External Storage endpoint. Other External Storage IDs start with `estrg_`.